# How to enforce an allowed range of Claude Code versions

An administrator can limit which Claude Code versions start by pairing two managed settings, a floor and a ceiling. Both require Claude Code v2.1.163 or later.

**1. Choose the floor.** `requiredMinimumVersion` names the oldest version allowed to start. An older version exits at startup and tells the user to update through your organization's approved method. On its own, `{ "requiredMinimumVersion": "2.1.285" }` blocks everything below 2.1.285.

**2. Choose the ceiling.** `requiredMaximumVersion` names the newest version allowed to start. A newer version exits at startup and tells the user to install an approved version through your organization's approved method.

**3. Write both to `managed-settings.json`.**

```json
{
  "requiredMinimumVersion": "2.1.285",
  "requiredMaximumVersion": "2.1.345"
}
```

With this file, versions below 2.1.285 and above 2.1.345 don't start.

**4. Check placement and format.** The two keys take effect only in managed settings. In a user, project or local settings file, Claude Code ignores them and shows no warning. Each value must be a three-part version string, and an invalid version is ignored. Both keys are unset by default, which means no floor and no ceiling.

**5. Allow for open sessions.** The minimum version check runs at startup only, so a session that is already running on an older version continues.

**6. Tell users how to recover.** A blocked developer still has `claude update`, `claude install` and `claude doctor`. These three commands keep working below the floor and above the ceiling.